We're evaluating the Zoho Payroll connector on Claude's marketplace. I assume the automation and monitoring side depends on what access it has been given. Correct?

Correct. The Zoho Payroll MCP connector's listing on Claude's marketplace ties those abilities to a condition: "With the required permissions, it can automate payroll workflows and monitor payment and compliance status." The sentence covers two abilities, automating payroll workflows and monitoring status, and the monitoring applies to both payment status and compliance status. Each of them is claimed only for the case where the Zoho Payroll connector holds the permissions it needs, so an evaluation should treat that access as a prerequisite for those features.